**Setting a token target for an entire agentic loop**

An agent built on the Claude Messages API spends tokens over many steps, and a developer may want a single budget that spans all of them. Claude Platform supports an advisory token budget covering the full agentic loop. The feature is called task budgets, and a request sets one with the parameter `output_config.task_budget`.